A hospitality startup's agent reviews a restaurant's web reservation book. The day view runs far to the right, and a specific "Notes" panel lies somewhere off screen. The developer wrote one scrolling function and can't make it suit both jobs.

The browser use tool (`browser_toolset_20260801`) on the Claude API splits them into two members. `scroll` works at a viewport position: it requires a `CoordinateTarget` and a `scroll_direction` of `"up"`, `"down"`, `"left"`, or `"right"`, with an optional `scroll_amount` of 1 to 10 wheel notches (default 3). That suits moving across the day view.

`scroll_to` requires only a `RefTarget`, a reference to an element such as `ref_2`, and brings that element into view. That suits the panel, once a supported model such as `claude-sonnet-5` holds its reference; `read_page` with `filter: "all"` lists elements outside the viewport. The startup's code implements both handlers.